**What prompt gets Claude Sonnet 5 to report everything in a code review?**

*I need wording. It keeps leaving out minor issues.*

Use the recommended language for Claude Sonnet 5, which makes coverage the goal and defers filtering:

```text
Report every issue you find, including ones you are uncertain about or consider low-severity. Do not filter for importance or confidence at this stage - a separate verification step will do that. Your goal here is coverage: it is better to surface a finding that later gets filtered out than to silently drop a real bug. For each finding, include your confidence level and an estimated severity so a downstream filter can rank them.
```

The last sentence asks for confidence and severity on each finding, which gives a later filter something to rank by.